One agent name stops being usable as soon as `"advisor": {"type": "enabled", "model": "claude-opus-5-6"}`, or the same member with another valid advisor model, is set in the `multiagent` block of a Claude Managed Agents (beta) agent. Listing an agent that carries exactly that name then draws a 400 response. The reservation comes from the enabled advisor, a model the primary thread consults mid-turn, and the name it claims is `anthropic.advisor`.